**`redirect_uris` and `workspace_id` on `platform_oauth_app_created`**

`redirect_uris` and `workspace_id` are optional fields on the `platform_oauth_app_created` activity in the Claude Compliance API feed at `GET /v1/compliance/activities`. `redirect_uris` is an array of strings listing the URIs that users may be sent back to after they authorize the OAuth app, and it is empty for an app that uses Apple App Attest. `workspace_id` is the tagged ID of the workspace to which the app is scoped, and it is null or absent when the app has no workspace scope.